Reviewing his first pull request for the `ant` CLI, a new engineer notices three things that are not crashes. The code breaks one of the project's written conventions, it exposes an option that the description never mentions, and one of its changes takes effect even when the new feature is disabled. He wonders whether any of this is worth raising.

`REVIEW.md` in anthropics/anthropic-cli lists all three as issues to report as Important, alongside functional bugs:

- A violation of the repository's `CLAUDE.md` is reported, and the reviewer quotes the rule that was broken.
- A new public name, parameter or option that the PR description does not list is reported.
- A behavior change that still applies with the PR's feature switched off is reported.

For the first finding, he copies the exact wording from `CLAUDE.md` into his comment.